For Claude's code to read what a tool sends back, the tool should return a string that can be deserialized, and its description should state clearly what the output looks like, such as the JSON structure and field types. These are the two things to check when results are parsed incorrectly on the Claude API. The advice applies to programmatic tool calling, the feature in which Claude calls tools from code running in a code execution container.